`return stub("TODO n", "...")` is the last line of each unfinished route handler in the Deal Desk starter app, from Anthropic's Claude Managed Agents workshop (cwc-workshops repository). It responds with a 501, and the UI shows a red error block naming the TODO. Request parsing is already written, and a comment sketches the SDK call. Code added between that comment and the stub makes the stub unreachable:

```ts
  const page = await client.beta.sessions.list({ limit: 30 });   // ← your code
  return Response.json(page.data);

  return stub("TODO 1", "client.beta.sessions.list()");          // ← now unreachable
```

The stream route, TODO 5, differs: `lib/sse.ts` provides a `write(event)` callback, and the participant writes the loop and deletes a `throw`.